A container with no network egress raises a practical question for tools that need external resources: their calls have to run outside the sandbox, which takes a protocol built for that purpose. Developers meet this when they host programmatic tool calling (Claude invoking tools through code) themselves in a restricted container. From Claude's perspective nothing differs from client-side direct execution, where the application runs the code locally. The sandboxed variant is called self-managed sandboxed execution.